**Why the weekly memo agent does not dispatch analysts**

A custom tool call needs something on the other side to send back a result. In live chat the workshop app's server does that job, running the analysts and returning their scorecards. On a scheduled run no orchestrator is present to respond, so the agent that writes the weekly memo relies on two direct inputs instead: the shared memory store and SEC filings from EDGAR. That is the design of the memo deployment in the Research Desk workshop, Anthropic's Claude Managed Agents exercise in the anthropics/cwc-workshops repository.